Getting attack success percentages much closer to zero, and considering a wider universe of attacks, were aims Anthropic set ahead of any broader release. It intended to get there by understanding more about current threats and those that might appear in the future. The percentages concerned prompt injection, where hidden instructions trick an AI into harmful actions, and the statement appeared in the August 25, 2025 announcement piloting Claude in Chrome.